Samir, a mobile developer, is certain he exported his API key an hour ago, but Claude Code tells him "Not authenticated". He is tempted to generate a new key.

Before doing that, he should check the three common reasons why Claude Code reports this even though `ANTHROPIC_API_KEY` was set.

First, the key may have been exported in a different shell from the one running Claude Code. This command shows whether the current shell has it:

```bash
echo $ANTHROPIC_API_KEY
```

Second, Claude Code may not yet have been told to trust the key. It prompts once on first use, and the key takes precedence over any OAuth session only after he approves it.

Third, the key may be a Console key while his organization requires SSO (single sign-on) login instead. In that case SSO is the way Samir has to sign in.